**Swift LSP in the Claude marketplace**

Swift LSP is a plugin in the Claude marketplace that gives Claude real-time code intelligence for the Swift programming language. Code intelligence here means information about a program's errors, definitions, references and types. The plugin obtains that information via SourceKit-LSP.

Four capabilities make up the plugin's description. Instant diagnostics report problems in the code. Go-to-definition leads from a name to the place where that name is defined, and find references works in the opposite direction, locating the places where the name is used. Type info tells Claude the type of something in the code.

The plugin has a single included component, a skill named `swift-lsp`. The skill's description repeats the same set of capabilities with slightly different wording: it uses SourceKit-LSP to give Claude instant error detection, go-to-definition, find-references and type info, and it names `.swift` files as the files these apply to. The description also lists phrases to trigger on, and one of them is "swift lsp".

Two marketplace labels place the plugin among other listings. Its categories are Engineering and Code. Its developer tier is Verified, which the marketplace explains in these words: "Verified plugins come from developers whose identity Anthropic has verified." The tier is therefore defined by a check on who the developer is. The listing also carries an Add to Claude link, which opens in a new tab.